**Before I propose customer-owned storage to my team: what release stage is it in, and what agreement would we be using it under?**

Customer-owned storage is part of Enterprise Frontier Safeguards (EFS), and EFS is in beta. It lets a workspace keep data in a bucket in your own cloud account. EFS is available under your agreement with Anthropic. Examples of the terms involved are the Internal use only terms, the [Commercial Terms of Service](https://www.anthropic.com/legal/commercial-terms), and the [Service Specific Terms](https://www.anthropic.com/legal/service-specific-terms). Those three are examples, so check your organization's own agreement when you write the proposal, and label the feature as beta.